How hard must a study site try before giving up on someone who has stopped coming to visits? A principal investigator planning a heart device trial wants a number and a time frame that every site can follow.

Anthropic's clinical-trial-protocol skill, in the anthropics/healthcare repository, gives both for participants who may be lost to follow-up, meaning they miss scheduled visits and cannot be reached. The protocol text that Claude drafts in Step 3 calls for at least 3 documented contact attempts, made via different methods and spread over at least 2-4 weeks. Three phone calls on one afternoon would meet neither the variety nor the timing requirement.

Each attempt is entered in the study records with four details: its date, time, method and outcome. The skill's protocols are preliminary and do not constitute FDA or IRB approval.